# On-Call Runbook: A Python Service Reports Claude API Failures

**Scope.** Services that call the Messages API through the Anthropic Python SDK. Confirm that the service runs the latest SDK version, which the handling below requires.

**Step 1: Establish the timing.** The moment of failure decides how the error is caught.

- *Before any stream started:* the error is caught by error code, HTTP status or connection failure. This includes streaming requests that failed at the outset.
- *After the stream started, with an error event (an error sent inside the stream):* identify it by its `error.type` or its error code value.
- *Connection lost in mid-stream:* the API delivers no error event, and the connection-error branch might not have caught the failure.

**Step 2: For a 429, find out which one.** The Messages API uses 429 for `enforced_spend_limit_reached`, the monthly spend cap code, among others. `anthropic.RateLimitError` matches the whole status, so alerts are only trustworthy if the clauses appear in this order:

```python
except anthropic.EnforcedSpendLimitReachedError as e:
    print("Monthly spend cap reached:", e.api_message)
except anthropic.RateLimitError as e:
    print("Rate limited. Request ID:", e.request_id)
```

With the order reversed, spend cap errors get reported as plain rate limiting.

**Step 3: Copy the evidence into the ticket.** `e.api_message` gives the API's `error.message` text, and `e.request_id` gives the `request_id`.

**Step 4: Follow up on a code that had no handler.** Look it up under `ErrorDetails` in the API reference, which lists every code. The doc comment of the SDK method names the class or constant for each code that the method can return. Insert the new branch ahead of all broader ones.